Address input workflows, multi-stop routes with turn-by-turn navigation, and text and nearby search with autocomplete are among the subjects for which developers can find detailed implementation guides. Dynamic map rendering is covered as well, down to markers, popups and customized map styles. These guides come bundled with the Amazon Location Service plugin, listed in the Claude plugin marketplace on claude.com.